**`tool_use` blocks from the computer toolset**

A `tool_use` block is the form in which Claude requests a desktop action when a Claude API request declares the computer toolset (`computer_toolset_20260801`). Its `name` is the member tool, meaning the specific action: `screenshot`, `left_click`, `type`, `zoom` and so on. The block also carries `"toolset_name": "computer"`. One turn often holds several of these calls. With other fields omitted, a call looks like this:

```json
{"type": "tool_use", "name": "left_click", "toolset_name": "computer"}
```